# Questions and answers: MCP messages and connections

MCP (the Model Context Protocol) connects an MCP client, which your application uses to reach tools, with an MCP server, which provides those tools.

**What do the client and the MCP server send each other?**

Once they are connected, they exchange specific message types that are defined in the MCP specification. The main ones you will work with come in two pairs: `ListToolsRequest`/`ListToolsResult` and `CallToolRequest`/`CallToolResult`.

**How does a client find out which tools an MCP server has?**

It sends a `ListToolsRequest`. The reply, a `ListToolsResult`, is the complete list of tools available on that MCP server.

**Which message runs a tool?**

`CallToolRequest` does. It tells the MCP server which specific tool to run and with which arguments. The execution results come back in a `CallToolResult`.

**Which side sends the requests in these pairs?**

The client sends both `ListToolsRequest` and `CallToolRequest`. The MCP server sends the matching `ListToolsResult` and `CallToolResult`.

**Over what connection do these messages usually travel?**

Standard input/output is the usual answer. In the most common setup, the MCP client and the MCP server run on one machine, for example an application server alongside a locally running GitHub MCP server, and communicate that way.

**Is standard input/output required?**

No. HTTP, WebSockets and various other network protocols can also connect an MCP client to an MCP server.